Reliability is the test for breaking an agent pipeline into separate stages: the split should happen only once a single agent fails to handle the job reliably. Before that, the steps can simply be part of one agent's prompt, which avoids extra complexity if the result is good enough. Anthropic gives this as its pro tip for sequential workflows in "Common workflow patterns for AI agents—and when to use them".